**Reading the `agent` object of a Claude Managed Agents session**

An operator who inspects a Managed Agents session may find a model or tool list that differs from the stored agent, while the agent ID and version match it exactly. This is expected. An agent is the persisted, versioned configuration, and a session is one stateful interaction that references it. A session can depart from its agent without touching it.

One route is the `agent_with_overrides` form at creation, shown here with the Python SDK:

```python
session = client.beta.sessions.create(
    agent={
        "type": "agent_with_overrides",
        "id": agent.id,
        "system": None,
    },
    environment_id=environment_id,
)
```

The response's `agent` object describes what the session actually runs with, in this case a cleared system prompt. Its `id` and `version` keep pointing at the base agent, so the session remains traceable to where it came from. The stored agent keeps its system prompt and gains no new version, because overrides are session-local.

The other route is `sessions.update()`, which changes `tools` or `mcp_servers` on an existing session while it is `idle`. That edit stays inside the session too: nothing flows back to the agent object, and no agent version is created.

Multiagent sessions add one boundary. Creation-time overrides reach the coordinator and its `{type: "self"}` copies. Roster agents that are referenced by ID always run with their own as-created configuration, so the cleared prompt above would leave those agents unchanged.